A developer at a legal-tech firm tried to let his deployed agent respond to messages while its tools were still running, and the API refused the change. The syntax was correct, so he wants to know what else blocked it.

In the Anthropic Terraform provider, the API refuses `async_tools = { enabled = {} }` on `anthropic_beta_deployment` if a model that the agent can use doesn't support async tools, the mode in which the agent keeps working during its tool calls. One unsupported model among those the agent can use is enough.

He can check support with the `anthropic_models` data source. Each item it returns shows whether that model supports the mode, in `capabilities.async_tools.supported`. Once every model available to the agent reports support there, this reason for refusing `enabled` no longer applies.